To tie a company's cost of revenue to its sales in an Excel model, Claude expresses cost of goods sold (COGS) as a percentage of revenue. Gross margin is modeled for each year, and the work is linked to the Assumptions tab. These three actions are grouped under the heading "Link to revenue" in the Cost of Revenue part of Step 3, Task 2, of the initiating-coverage skill, which Anthropic publishes in the equity-research plugin of its financial-services repository.